When a protocol amendment introduces new risks, consent has to be obtained again. The revised informed consent form goes to the institutional review board (IRB), and the updated version is signed by people already enrolled as well as by new participants. This re-consent rule sits in Section 10.1, Informed Consent Process, of Anthropic's clinical-trial-protocol skill in the anthropics/life-sciences repository.